**Nine hundred recaps when the keynote ends**

As soon as the closing keynote finishes, a conference app is meant to start a personalized recap job for each of 900 attendees. The developer's first draft fires all 900 start calls in the same few seconds.

Each job is a new session in Claude Managed Agents (beta), so each call goes to a create endpoint. Create endpoints, which include those that create agents, sessions, and environments, carry the lower of the two endpoint limits: 300 requests per minute for each organization. The higher figure of 1,200 requests per minute belongs to read endpoints such as retrieve, list, and stream, and it does not cover starting sessions.

At 300 per minute, 900 session creations need about three minutes, so the app should queue them and release them gradually. The organization's spend limits and usage-tier rate limits apply during the burst too.